**Why doesn't Claude see the warning that my PostToolUse hook writes to stderr?**

*In Claude Code, my hook runs after a tool, prints a warning to stderr, and exits 0. I figured exit 2 was pointless because the tool has already finished.*

Stderr from a hook that exits 0 never reaches Claude. Exit 2 is the right tool here: from a `PostToolUse` or `PostToolUseFailure` hook, it lets Claude see the stderr even though the tool already ran.

```bash
echo "Warning: the edited file fails lint" >&2
exit 2
```

If you only want to read an exit-0 hook's stderr yourself, on events such as `PreToolUse`, enable debug logging.